A sales team was just given a brand-new role in its company's Claude Enterprise organization. The reps now complain that Claude asks them to confirm every single action in their connected tools. The administrator doesn't remember asking for that.

This is the default. A newly created custom role starts at "Needs approval" on every connector, which makes all tools available but has members confirm each call. The create-role flow steps through the Connectors tab so that the admin sees the default before saving.

To change it, the administrator opens Organization settings > Roles, selects the sales role and goes to the Connectors tab. A connector can be raised to "Always allow," which lets members set their own approval to "Always allow," or lowered to "Blocked," which hides it from the role. A role's grant can't widen past the organization-wide tool policy.